**Review: proposed changes to a hosted Claude Agent SDK research agent**

The deployment under review follows the Claude Cookbook's hosting notebook of May 22, 2026: a Python research agent built with the Claude Agent SDK, served from a container over HTTP. A teammate proposed three changes.

**Proposal 1: give the hosted agent the Read tool again, as on the laptop.** Rejected. The laptop version has WebSearch and Read, and the hosted server deliberately allows WebSearch only. Because the server offers no upload path, no user file exists for Read to open. What remains within its reach is other sessions' transcripts and the container's own environment. A web result containing a prompt injection could steer the agent into leaking them.

Those transcripts are substantial. A session in the Claude Agent SDK is one conversation, made up of its prompt history, tool calls and results, and the SDK writes all of it to disk so that `resume=` can pick the conversation up later.

**Proposal 2: check caller credentials inside the agent.** Rejected. In this architecture a caller reaches the agent container through a gateway, and authentication happens at that gateway. It is not the agent's job.

**Proposal 3: stop persisting `/data`.** Rejected. The agent container persists its sessions to `/data`. Continuing a conversation with `resume=` depends on what the SDK wrote to disk, and persisted transcripts are what let a conversation survive a restart.

Proposals 1 and 3 are linked. Session transcripts have to be stored for conversations to continue, and their presence on the container's filesystem is one of the reasons that Read stays off the hosted tool list.